**Replace IP Allowlist (Claude API, beta)**

Replace IP Allowlist is the beta Claude API endpoint that writes an organization's IP allowlist, its list of IP ranges.

```
POST /v1/organizations/ip_allowlist
```

It swaps the existing list for a new one in one atomic write. Any range that the request leaves out is removed, so a range that should stay must appear in the new list. The call does not turn enforcement of the allowlist on or off.